A genealogy-research service keeps a fallback list of Claude models and sends the same request settings to whichever one it picks. The primary model uses the second-highest setting for long research runs, and the fallback is Claude Opus 4.6.

That shared configuration breaks down, because the top two levels of the effort parameter are not supported uniformly. Claude 4.7 and later models support both `xhigh` and `max`. Three other models support `max` but not `xhigh`: Claude Mythos Preview, Claude Opus 4.6 and Claude Sonnet 4.6. No further model supports `max`.

Although `xhigh` sits below `max`, a model that offers `max` doesn't necessarily offer `xhigh`. The developer should store the value of `output_config.effort` per model, so that Messages API requests to Claude Opus 4.6 use a level it supports, such as `high` or `max`.